Three pieces of information go into modifying a Claude Managed Agents agent with the Go SDK: the agent's ID, the version it is currently at, and the new field values. In the example, `agent` is an agent created earlier and the new value is a system prompt. The ID is a positional argument, while `Version` and `System` sit in the params struct. The beta method that accepts them, and produces a new version when the agent changes, is `client.Beta.Agents.Update`.

```go
revised, err := client.Beta.Agents.Update(ctx, agent.ID, anthropic.BetaAgentUpdateParams{
    Version: anthropic.Int(agent.Version),
    System:  anthropic.String("You are a careful reviewer. Explain each finding."),
})
if err != nil {
    panic(err)
}
fmt.Println(revised.Version)
```